**Pre-launch checklist for Claude API features that rely on automatic caching**

Automatic prompt caching is requested through a top-level `cache_control` field, and the Claude API then chooses the breakpoint, the end of the cached prefix. Several of its failure modes raise no error, so run through these checks before shipping.

- [ ] **The end of the prompt will be sent again.** A conversation history is reused on the next turn. Retrieved rows, per-request context and one-off questions are not. With such a tail, the automatic breakpoint falls after the unique content, and each call pays the write premium on bytes that no later call reads. Mark the end of the shared portion explicitly instead.
- [ ] **A cacheable block exists.** An ineligible final block makes the system walk back quietly to the nearest eligible one. If there is none, the request is simply not cached.
- [ ] **Usage numbers look healthy.** Writes on every request, combined with reads that never reach the size of the shared prefix, mean that money is going to a unique tail. In Python, reads are available as:

```python
response.usage.cache_read_input_tokens
```

  Compare them with `cache_creation_input_tokens` over several requests.
- [ ] **Agent loops anchor the system prefix.** The robust arrangement pairs one explicit breakpoint on the last static system block with automatic caching for the growing tail, where automatic caching is available. The marker guarantees a read point for the costly shared part regardless of later changes in `messages`. In the JSON request body:

```json
{
  "cache_control": {"type": "ephemeral"},
  "system": [
    {"type": "text", "text": "<static prefix>", "cache_control": {"type": "ephemeral"}}
  ]
}
```